# Decision Guide: Where to Look When Building on the Zoom Quality Management API

The Zoom plugin, found at `partner-built/zoom-plugin` in Anthropic's knowledge-work-plugins GitHub repository, includes a rest-api skill with a reference file called `quality-management.md`. That file points different questions to different places.

**Which endpoints exist, and what are their exact methods and paths?**
Read `quality-management.md` itself. It calls itself the authoritative endpoint inventory for Quality Management and says that it mirrors the official Zoom API Hub OpenAPI document for the product area. Its methods and paths are generated from the official API Hub `paths` object, and endpoint discovery and inventory are its stated uses.

**Which scopes does a call need?**
Go to the Zoom API Hub page for that operation. The reference warns that scope names are defined for each operation and frequently use granular scope names, and it says to check the exact scopes there before implementation.

**How should calls be orchestrated?**
Open the rest-api skill's `../examples/` folder, which the reference recommends for orchestration patterns.

**Can a path name be taken from an example?**
The reference advises against relying on the examples for this. In its words, `../examples/` is to be used "for orchestration patterns, not as the canonical source of path names." Path names should come from the inventory.

**How does authentication work?**
The reference links to a neighboring file, `authentication.md`, for authentication details.